**How do I make scheduled-task tool approvals expire in Claude Desktop on 3P?**

Users approve an MCP tool once for a recurring task and it stays approved. I'd like a monthly re-check.

**Answer:** Set the managed-configuration key `mcpScheduledTaskApprovalLifetimeDays` to a whole number of days from `1` to `3650`:

```json
{ "mcpScheduledTaskApprovalLifetimeDays": 30 }
```

With `30`, the standing-approval option in the prompt reads **Allow for 30 days**. The clock starts when the user chooses it, and after 30 days the task asks again. Pick a value comfortably longer than the time between the task's runs. The key requires Claude Desktop 2.7032.0 or later, so add it after your devices run that release. An allow rule already saved in Claude Code's own settings files for Code sessions isn't covered by the limit.